**`claude_project_id` and `claude_project_ids` across child organizations**

`group_by[]=claude_project_id` returns a row per project, and `claude_project_ids[]` restricts a report to named projects. Both work with a parent organization's key in the Claude Platform Usage and Cost Analytics API (beta header `analytics-usage-cost-2026-08-24`), on one condition: every organization that the request reads must have access to project tags. If any of them lacks that access, the API answers `400`. Naming only the organizations that do have access in `organization_ids` (curl: `organization_ids[]`; java: `organizationIds`; php: `organizationIDs`; csharp: `OrganizationIds`; go: `OrganizationIDs`) keeps the others out of the request.